**A handful of rows failed in my TRES contacts import. Do I need to cut the file down to just those rows before trying again?**

You don't. The tres-import-contacts skill in the TRES Finance plugin for Claude Code suggests retrying by running it again with the very same file. Contacts that were imported the first time are simply updated, because, as the skill states, the mutation is idempotent for names: setting the same name on the same address a second time leaves the same result. Bear in mind that the claim covers names. The tag mutation, `setCustomAccountNameLabelTags`, replaces whatever tags an address has with the ones in the file each time it is called.